Rafael, a freelancer, times his Claude Code tasks with a stopwatch and jots down which ones he cancelled partway. He would like that record kept for him.

A Claude Code mod can handle `turn.complete`, which fires when a turn, everything Claude does in answer to one prompt, has ended. That includes a turn the user interrupted, where `e.isAborted` is `true`, and a subagent's turn, where `e.agentId` is set. The event `e` carries:

- `e.reason`: `answer`, `aborted`, `refusal`, or `error`
- `e.answer`: Claude's final text
- `e.durationMs`: how long the turn took
- `e.usage`: the turn's token totals

This JavaScript hook logs the outcome for the main conversation only:

```javascript
on('turn.complete', async ($, e, next) => {
  if (!e.agentId) $.ui.log(e.reason + ' after ' + e.durationMs + ' ms')
  return next(e)
})
```